Fallback logic for Claude fast mode (`speed: "fast"`) needs its own resend step for temporary server trouble, not just a branch for rate limits. Overloaded errors and internal server errors are transient, and an Anthropic SDK retries them unless its retries have been disabled. Disabling them is exactly what happens when the initial fast request sets `max_retries` (the Python name) to `0` in order to fail fast on a `429`.